**A tour of the `merchant-agent/managed-agents` files**

The anthropics/commerce-agents repository keeps the Managed Agents version of its merchant agent in `merchant-agent/managed-agents`. Four entries in that directory and one script outside it make up the path.

`merchant-agent/agent.yaml` is the manifest, the declaration of what the hosted agent is. Besides the model and effort, it lists 5 skills, 18 merchant tools and 4 presentation tools.

`merchant-agent/system.md` holds the system prompt. It is derived from `merchant_agent.prompt.build_static_system`, and a header at the top of the file records what differs.

`merchant-mcp-server/` contains the reference MCP server, which exposes a `MerchantBackend` to the agent. A real deployment replaces this piece. Started with the command below, it listens at `127.0.0.1:8201/mcp` and is reached from outside through an HTTPS tunnel or a gateway.

```bash
python merchant-agent/managed-agents/merchant-mcp-server/merchant_mcp_server.py
```

`scheduled-digest/` is a headless digest run intended for a job scheduler. Although it lives in this directory, it uses the Messages API runtime.

`../../scripts/deploy_managed_agent.sh` resolves the manifest through `commerce_common.manifest` and posts it. Called with only the agent directory, it does a dry run and prints the body it would send to `/v1/agents`. The `--live` flag, used after exporting `ANTHROPIC_API_KEY` and `MERCHANT_MCP_URL=https://<YOUR_HOST>/mcp`, makes it upload the five skills, create the agent and print the agent's id.

```bash
scripts/deploy_managed_agent.sh merchant-agent/managed-agents/merchant-agent --live
```